`client.organization.plugins.create()` in the Anthropic Python SDK creates a plugin through the Claude Enterprise Plugins API. Open an archive in binary mode, pass it in `files`, and read `id` and `served_version_id` (the version members are served) from the returned plugin. Be careful when automating this call, because the SDK can send a failed upload again by itself.

```python
client = anthropic.Anthropic()

with open("dist/sales-toolkit.zip", "rb") as archive:
    plugin = client.organization.plugins.create(
        files=[archive],
        release_notes="First release",
    )

print(f"id: {plugin.id}")
print(f"served_version_id: {plugin.served_version_id}")
```